**Q: I keep my investments at Interactive Brokers. Is there any way to hook that account up to Claude, or do I have to paste in statements by hand?**

You can connect the account itself. The Claude marketplace has a listing for Interactive Brokers, also written IBKR, which carries the tagline "Trade, invest, analyze, and manage global markets." According to that listing, you connect your Interactive Brokers account to Claude and then manage your portfolio through natural language, meaning you type ordinary questions and requests to Claude. The listing page on claude.com has an "Add to Claude" button, which opens in a new tab.